Effective Description, according to Claude Academy's "AI Fluency for K-12 Educators" course, provides specific context. Description is the skill of communicating a vision so an AI model can act on it, and the course names three subjects for teachers to share: themselves, their students' needs and their teaching habits. Its position on quantity is direct: the more a teacher shares on these subjects, the better.